**Turning off prompt caching in Claude Code for debugging**

When investigating how caching behaves with a particular model or provider, it can help to run Claude Code without it. The switch is an environment variable with the value `1`, chosen by scope. For Fable alone, use `DISABLE_PROMPT_CACHING_FABLE`. For the default Opus, Sonnet, or Haiku model, use `DISABLE_PROMPT_CACHING_OPUS`, `DISABLE_PROMPT_CACHING_SONNET`, or `DISABLE_PROMPT_CACHING_HAIKU` respectively. To cover every model, use `DISABLE_PROMPT_CACHING`.

```bash
export DISABLE_PROMPT_CACHING_OPUS=1
```